# Troubleshooting MCP Events: duplicate, missing and misordered events

These entries apply to clients of MCP Events, the Beta MCP extension identified as `io.modelcontextprotocol/events`. A *cursor* is the opaque, server-defined stream position that comes with delivered events.

**The agent handles the same event twice.**
The client is probably not deduplicating. An upstream event keeps the same `eventId`, so track the IDs seen within a subscription and drop any event whose ID has already appeared.

**After a restart, the client misses events that happened while it was down.**
Check where the cursor is kept. The latest cursor for every subscription belongs in durable storage, and the client should resubscribe with it. Subscribing with a `null` cursor means "start from now".

**The server reports `truncated: true` on resume.**
The server could not serve from the stored position, so there may be a gap. If the gap matters to the agent's work, call tools to re-read the authoritative state.

**The server always returns `cursor: null`.**
This is expected for an event type without addressable history, because replay is optional per event type. Such a subscription begins at the present each time, and events from a period of disconnection are unrecoverable.

**Events arrive out of sequence.**
Look at the delivery mode. Poll (`events/poll`) and push (`events/stream`) keep events in order within a subscription. Webhook delivery (`events/subscribe`) orders them on a best-effort basis only, so a webhook client should sort by the `timestamp` field when sequence is important.